**Does `bundles.update` append to a Claude Tag Bundle's instructions? I only want to add one line.**

It replaces them. In the Python SDK, the method takes the Bundle's `capp_` ID as its first argument and an `instructions` keyword, and the text that you send becomes the Bundle's instructions:

```python
client = anthropic.Anthropic()

bundle = client.beta.organization.claude_tag.bundles.update(
    "capp_011CZkZjLP1cWxj5EtMmdgbq",
    instructions="Look for an open issue before you file one.",
)

print(bundle.instructions)
```

To add a line, send the existing text and the new line together. Watch for variables that end up empty, because `instructions=""` clears the instructions. The text must follow the rules for Bundle instructions, and only sessions that start after the update receive it. The Claude Tag API is in beta for Claude Enterprise organizations only, and the key needs `write:claude_tag`.